Before rolling out a new workflow to the trading desk, a bank's platform engineer needs to list which data tools a swap analysis will call and where its market know-how comes from.

For the `/analyze-swap-curve` command in the partner-built LSEG Financial Analytics Plugin (anthropics/financial-services repository on GitHub), the list has three LSEG tools. `ir_swap` handles swap pricing, `interest_rate_curve` supplies the government interest rate curve, and `inflation_curve` supplies the inflation curve. Each one feeds a different part of the result: the swap curve itself, the government overlay and the real rate decomposition. For domain knowledge on curve analysis and trade construction, the command refers to the plugin's swap-curve-strategy skill. It also points to CONNECTORS.md for the available tools, which gives the engineer a second file to check.